**Threshold compaction blocks and the preserved-thinking check**

A threshold compaction block, produced by the Claude API's own server-side compaction, restarts the preserved-thinking check on `messages`. That check matches each `thinking` block's signature against the conversation as sent, on models such as Claude Fable 5.2, Claude Opus 5.5 and Claude Haiku 5.5. The restart covers messages only: the top-level `system` prompt and the `tools` set stay checked after the block. Server-side compaction and context editing are the preferred tools for shrinking a long conversation on these models, ahead of rewriting history on the client.